**Some tools from my MCP server never show up in Claude Code. Is there a way to see why? Separately, does the Claude apps gateway report context sizes?**

Check `/mcp`. Since Claude Code 2.1.323, it shows how many of a server's tools were left out because the API would reject their input schema, and it says why.

For the gateway, the answer is yes for some models. In 2.1.323 the Claude apps gateway's `/v1/models` was improved to state `max_input_tokens` for models whose context window is certain on every upstream. That certainty is the condition, so the improvement does not promise the field for every model listed.